**Placeholders for a `null` attestation (rows 9 and 15)**

A placeholder stands in for what one source lacks and is kept apart from stored activities. The Compliance API's daily Security posture check stores one in two cases where the newest activity is `attested`, `changed`, or `renewed` and `attestation` is `null`. Row 9 is Expected: the activity has `accepted_risk` and `status` is `passed`, `matches_profile`, or `exceeds_baseline`. Row 15 is Look into: no earlier decision-table row fits, the attestation was most likely cleared, and you also flag it for review once.